**Decision guide: does Niteshift match your team's situation?**

Niteshift is listed in the Claude Marketplace as an "Agent Cloud Platform" powered by Claude. It calls itself a cloud agent platform and a cloud development stack built for every coding agent, and it addresses fast-moving AI-native teams seeking higher product velocity. The questions below pair common situations with what Niteshift says it offers.

**Is your backlog full of routine items?** Niteshift lets teams automate bug fixes, feature requests and performance optimizations. The company says you set up the automations once and they remove such work from your engineering backlog.

**Do you want many experiments running, or agents delegating to other agents?** Multi-agent orchestration is the relevant feature. You hand agents a goal, and they spin up multiple dev environments to support scaled experimentation or sub-agent delegation.

**Does your team include non-technical members?** Niteshift states that a single setup standardizes the team's dev environment, and that changes or optimizations reach everyone right away, technical or not.

**Do you want Anthropic to bill you for the Claude usage?** Niteshift supports linked billing, which is in beta. You can link your Claude Platform organization in Niteshift if Anthropic bills that organization directly, and Anthropic then charges you for the Claude usage there.

**Do you hold an Anthropic commitment or credits?** With linked billing (beta), an existing commitment can be used, and pay as you go is the alternative. Some credits can't be used. Expect any subscription that Niteshift charges to be billed separately.